Automating development, measuring performance and improving continuously are three outcomes that a Claude Marketplace listing in the Agentic Infrastructure category says its product helps teams reach. It credits evals, benchmarks and self-improvement that come built into the platform. The product making this claim is Warp, an open platform on which engineering teams build and run cloud software factories.